The final action in a manual update of Claude for Android is a tap on the "Update" button shown next to the app's name in the Google Play Store app. Reaching that button takes one step from the "Manage apps & device" screen: find Updates available and tap the option beneath it, which is called "See details."